`resumption-2026-10-08` is the beta header of Resumable Messages, a Claude API feature for resuming a turn that paused. The feature is enabled on individual requests, so adopting it is the developer's decision. A request that enables it can pause with or without streaming, and every response to such a request carries `stop_details`. When the turn can be resumed, `stop_details.resumption` holds a token:

```json
{"type": "available", "token": "..."}
```

Supported models include `claude-opus-5-5`, `claude-sonnet-5-6` and `claude-haiku-5-5`. On Amazon Bedrock the beta is not available in AWS GovCloud, and on `bedrock-runtime` it works through InvokeModel only, not Converse.